**Choosing between the Messages API and Claude Managed Agents**

Anthropic gives developers two routes for building with Claude, and the choice depends mostly on who should own the agent loop. An agent loop is the code that repeatedly calls the model, runs the tools it asks for and feeds the results back.

The Messages API is direct prompting access to the model. Pick it when you want to write a custom loop and need fine-grained control over each step.

Claude Managed Agents, currently in beta, is a ready-made agent harness that you configure and that runs in managed infrastructure. It is aimed at long-running tasks and asynchronous work. With it, you skip writing the loop, the sandbox, the tool execution layer and the runtime. Claude operates as an autonomous agent in a fully managed environment, where it can securely run code, execute commands, read files and browse the web.

These questions help settle the decision:

- **Will the job take minutes or hours and involve many tool calls?** That is the long-running workload Managed Agents targets.
- **Must files and conversation history survive from one interaction to the next?** Managed Agents sessions are stateful, with persistent filesystems and retained history.
- **Do you want performance work handled by the harness?** The Managed Agents harness supports prompt caching, compaction and other optimizations as built-in features, which help keep agent output both efficient and high in quality.
- **Is the design of the loop itself what you need to control?** Then the Messages API fits better, since custom loops are what it is best for.

A team automating a two-hour codebase cleanup would lean toward Managed Agents. A team experimenting with its own step-by-step orchestration logic would lean toward the Messages API.